**Where to find Zoom Video SDK UI Toolkit samples and references: a briefing**

The Zoom plugin in Anthropic's `anthropics/knowledge-work-plugins` repository includes a video-sdk skill, and that skill carries a reference file on the Video SDK UI Toolkit. The toolkit is a pre-built, low-code video chat interface powered by the Zoom Video SDK, so a developer does not have to build the video UI from scratch.

That reference points to sample repositories for four web frameworks: React, Angular, Vue.js and Vanilla JS (plain JavaScript). Each sample is hosted on GitHub under the `zoom` organization:

| Framework | Sample repository |
|---|---|
| React | `zoom/videosdk-zoom-ui-toolkit-react-sample` |
| Angular | `zoom/videosdk-zoom-ui-toolkit-angular-sample` |
| Vue.js | `zoom/videosdk-zoom-ui-toolkit-vuejs-sample` |
| Vanilla JS | `zoom/videosdk-zoom-ui-toolkit-javascript-sample` |

All four names share the prefix `videosdk-zoom-ui-toolkit-` and the suffix `-sample`. The middle word is `react`, `angular`, `vuejs` or `javascript`. The Vue.js repository drops the dot, and the Vanilla JS repository is named with `javascript`.

Three further resources cover the web toolkit itself. Zoom's official documentation is at https://developers.zoom.us/docs/video-sdk/web/ui-toolkit/. The npm package is `@zoom/videosdk-zoom-ui-toolkit`, listed at https://www.npmjs.com/package/@zoom/videosdk-zoom-ui-toolkit. The toolkit's GitHub repository is `zoom/videosdk-zoom-ui-toolkit-web`, at https://github.com/zoom/videosdk-zoom-ui-toolkit-web. That repository is separate from the four framework samples.